Launch week is coming for Marek, who promotes a language-learning app, and he has several new items to set up in Voluum, his ad-tracking platform. He wants to know which of them he could create by asking Claude.

The Voluum plugin in the Claude marketplace lists six tools whose names begin with `create_`:

```
create_affiliate_network
create_campaign
create_custom_column
create_flow
create_integration
create_lander
```

By their names, these cover an affiliate network, a campaign, a custom column, a flow, an integration and a lander. Marek makes his requests in natural language after connecting the plugin, which uses his own Voluum OAuth login and acts on his behalf against the live Voluum API. For creating from CSV, the plugin lists separate tools, `bulk_create_landers_csv` and `bulk_create_offers_csv`.